Getting context across efficiently, improving a draft through iteration and confirming that the finished doc works for its readers are three aims that come up when someone writes a proposal, technical spec, decision doc or other structured documentation with Claude. Anthropic publishes a set of instructions for Claude built around those aims, in the form of a structured co-authoring workflow. That skill is named doc-coauthoring, and its file is `skills/doc-coauthoring/SKILL.md` in the anthropics/skills repository on GitHub.